**Where's the option to remove an attestation, and who is allowed to use it?**

*I'm on the Security posture page in claude.ai. On one control I see a menu, on another just a trash icon.*

A member who can attest on the page can also clear an attestation. Open the control's details and look at the end of the attestation's line, where the actions menu contains **Clear attestation**.

For some attestations, a button with a trash icon takes the place of that menu. One example is an attestation that has ended on an automatic control or an information-only control. The page asks for confirmation, and clearing permanently deletes the attestation's comment, even one you cannot see.